**Sizes and caption rules for repurposing a post in social-content-engine?**

The skill, part of Anthropic's Small Business plugin, has a repurposing matrix. A 1080×1080 square feed post converts four ways:

| Becomes | Size | Caption change |
|---|---|---|
| Story / Reels cover | 1080×1920 | Shorter, one line, add a sticker prompt |
| Facebook feed | 1200×630 | Same message, drop hashtags to 2 |
| LinkedIn | 1200×627 | Reframe to the business outcome, no hashtags |
| Newsletter block | 600×400 | Becomes a section header, no CTA of its own |

CTA means call to action. Separately, slide 1 of a carousel can become a 1080×1080 standalone feed post. Its caption must be self-contained and cannot assume that the reader sees slides 2 and later.